A logistics startup runs a parcel-tracking agent on Claude Managed Agents. The agent calls a courier's ordinary REST API, which needs a key and has no MCP server. The developer assumed that managed secrets were only for MCP, so he planned to hard-code the key into the script that the agent runs.

Vaults, the Managed Agents stores for credentials that Anthropic manages on a developer's behalf, are not limited to MCP. They also accept `environment_variable` credentials. Such a credential is substituted into outbound requests at egress, meaning at the point where the request goes out.

He creates the credential in a vault with `POST /v1/vaults/{vault_id}/credentials` (`client.Beta.Vaults.New` creates the vault itself in the Go SDK) and attaches the vault to the session with `vault_ids`. Managed Agents is in beta: direct HTTP calls send `anthropic-beta: managed-agents-2026-04-01`.